**In Claude Code's auto mode, a dangerous `rm` always pops up a permission dialog, doesn't it?**

Not from that check as of Claude Code 2.1.218. In that release, three checks in auto mode stopped opening permission dialogs: the dangerous-rm check, the background-`&` check and the suspicious-Windows-path check. The auto-mode classifier adjudicates those cases instead.

A matching change applied to plan mode used with auto. When the static analyzer cannot prove that a Bash command is read-only, 2.1.218 no longer prompts you about it, and the auto-mode classifier judges the command.